**How to build and refine a visual in a Claude conversation**

Custom visuals in chat is the Claude feature that builds diagrams, charts, and interactive visuals directly in a conversation. The Claude Help Center covers it under that name. It is a beta feature on Claude web and Claude desktop.

1. **Start in Claude on the web or desktop.** These are the two places where the beta is offered.

2. **Describe the diagram, chart, or interactive visual you want.** For example: "Make a chart comparing these four monthly sales totals," followed by the numbers. Claude builds the visual in the conversation, generating it with HTML and SVG, which are markup languages for web content and vector graphics.

3. **Interact with the result.** Since the visual is made of HTML and SVG, you can work with it right there in the chat.

4. **Ask follow-up questions.** The visual stays part of the discussion, so you can ask about what it shows: "Which month had the largest change from the one before it?"

5. **Have Claude adjust it.** When the first version is not what you need, say what should change, such as "Order the months from highest total to lowest." Claude can revise the visual as the conversation continues, and you can keep alternating between questions and changes as you go.

For more detail on the feature, look up "Custom visuals in chat" in the Claude Help Center.